Fred Turner, CEO of the health insurer Curative, believes that faster provider contracting helps small medical practices stay independent. His reasoning concerns the wait a new practice faces before insurance payments begin. "If you start a medical practice and it takes three months to get in network and credentialed, you're just not getting paid for three months," he said in Anthropic's November 10, 2026 article on Curative's Claude-based agents.